# Decision guide: direct calls or programmatic calls for a Claude API tool

Programmatic tool calling (PTC) lets Claude call tools from Python code in the code execution environment. The Claude Cookbook tutorial of November 24, 2025 enables it through the Python SDK's beta messages API with `"advanced-tool-use-2025-11-20"`. The questions below help decide how to set up each tool.

**Does the task repeat one tool many times?** PTC fits, because Claude's code can issue the calls in parallel. In the tutorial, `claude-sonnet-4-6` prepared one expense lookup per team member and ran the batch together:

```python
expense_tasks = [
    get_expenses({'employee_id': member['id'], 'quarter': 'Q3'})
    for member in team_members
]
expenses_results = await asyncio.gather(*expense_tasks)
```

**Is the tool safe for programmatic or repeated execution?** Opt in only tools that are. A tool without `allowed_callers` defaults to model-only invocation, `["code_execution_20250825"]` opens it to code, and `["direct", "code_execution_20250825"]` allows both.

**Do you need to know which route a call took?** Read the `caller` field on the `tool_use` block:

```python
caller_type = block.caller["type"]
if caller_type == "code_execution_20250825":
    print(f"[PTC] Tool called from code execution environment: {tool_name}")
elif caller_type == "direct":
    print(f"[Direct] Tool called by model: {tool_name}")
```

The value `"direct"` marks a call the model made on its own, and `"code_execution_20250825"` marks one made by Claude's code.

**Is the workflow stateful across turns?** If so, keep track of the code execution container. The response supplies `response.container.id`, a value prefixed `container_`, and `response.container.expires_at`. Send the ID on later requests with `extra_body={"container": container_id}`. An expired container means starting the workflow over. A single-turn workflow can skip passing the container ID.